**The portfolio site Claude Sonnet 5 made me was lovely. Then I asked for an internal log viewer and got basically the same look. What happened?**

You likely met its house style. Given an open-ended frontend or design brief, Claude Sonnet 5 might settle into one consistent default visual style. That default can read well for some briefs, as it did for your portfolio, yet fit poorly elsewhere. Dev tools like your log viewer are among the weak matches, along with dashboards, fintech, healthcare, and enterprise apps.

For those products, don't leave the visual direction open. Either write a concrete spec with colors, typography, and layout, or have Claude Sonnet 5 propose several directions before it builds anything.